`.proxied` is the `auth:` value that routes an app's Claude requests through your own back end. It belongs to `ClaudeLanguageModel` in Claude for Foundation Models, the beta Swift package for Apple's Foundation Models framework. The relay at `baseURL` adds the Claude API credential server-side, so the app ships no key. The other two values are `.appAttest`, for shipping without a back end, and `.apiKey`, for development iteration only.

```swift
ClaudeLanguageModel(
  name: .sonnet5,
  auth: .proxied(headers: ["X-App-Token": "..."]),
  baseURL: URL(string: "https://api.example.com/claude")!
)
```